**Will Claude add friendly touches like "great to hear from you again" to warm up my replies?**

Only when they are true. One rule in the inbox-manager skill of Anthropic's Small Business plugin is "Never invent context." A draft should not say "great to hear from you again" if there is no prior thread with that person. Likewise, it should leave out "hope the install went well" when nothing indicates that the install did go well. The rule applies to every reply Claude drafts under the owner's name, whatever the type of email.